# Worked example: quoting a revised part

This hypothetical case follows the hours ladder of the `quote-build` skill in Anthropic's Claude for Manufacturing plugin, which ranks sources of machine hours from rung 1 (routing) through rung 2 (closed-job actuals) and rung 3 (geometry-derived) to rung 4 (first principles). A customer asks for 50 pieces at Rev 2.

**Inputs.** The skill looks for routings in the `routings` tab of consolidated dataset v4 or a routing file, and for actuals in the `operation_actuals` tab or an actuals file. Had either been absent, it would report for this part that rung 1 or rung 2 does not exist.

**Routing.** The only routing is for Rev 1. Rung 1 needs a routing for the revision being quoted, so the internal sheet shows "Rev 1 routing — superseded, not used" and no price is built on it at any rung. A routing recording no revision would instead have been usable, labelled "routing revision not recorded — confirm it is current for Rev X".

**Actuals.** Recorded actuals exist from Rev 1 jobs. The revision history shows that Rev 2 changed a feature cut at op 20, so for op 20 those actuals serve as a cross-check only. Op 10 was untouched by the change and keeps them at rung 2, labelled as run at Rev 1.

**A lumped total.** Another record gives 25 hours for 200 pieces with no split between setup, a cost per job, and run, a cost per piece. Dividing gives 0.125 h/pc, but the skill does not apply that rate at 50 pieces, since the share of setup in the 25 hours is unknown. It states the unknown split, does the quantity-break arithmetic from the highest rung that separates setup from run, and prints the 25 hours beside it at the quantity of 200.